The first lines of every reply are missing in a subtitle-editing tool built in C#. Its developer already calls the listening method ahead of the request, so the order looks right.

The tool uses Claude Managed Agents (beta, under `client.Beta`), where a session reports its work as a stream of events. A stream delivers only events that come after it connects, and plain `StreamStreaming` doesn't connect until the code starts reading it. Calling it early is therefore not enough. Open the stream through `WithRawResponse`, await it, and only then send anything to the session:

```csharp
using var stream = await client.Beta.Sessions.Events.WithRawResponse.StreamStreaming(session.ID);
// Send the first event here, then read:
await foreach (var e in stream.Enumerate())
{
    // handle e.Value
}
```

With the connection in place first, the events that follow the request count as later events and are delivered.